**Backup and validation: two warnings for text editor implementers**

Backup and validation are two of the warnings that apply to anyone implementing the Claude API text editor tool (`str_replace_based_edit_tool`). Backup means always creating a copy before allowing edits to important files. Validation means checking all inputs, such as `path`, `old_str`, `new_str` or `insert_line`, to prevent unintended changes. Both are duties of the developer's code, because the application is what executes the commands that Claude requests against the local filesystem.